**My Python tool runner finished early with a strange answer. How can I tell whether Claude's output failed my schema, and how do I try again?**

Inspect the last message. On models later than Claude 5.5, a final stop reason of `schema_enforcement_failed` means the response didn't match your schema. With the beta tool runner in the Claude Python SDK, where `runner` comes from `client.beta.messages.tool_runner(...)`:

```python
final_message = runner.until_done()
if final_message.stop_reason == "schema_enforcement_failed":
    print("Output did not match the schema")
```

For the retry, create a fresh runner and give it a conversation that excludes the failed turn. Keep in mind that a JSON output format can produce a parse error in place of this exit.